A game developer named Tomás started Claude Code in a studio project, saw a dialog asking whether to allow one of the project's MCP servers, and turned it down. Later he noticed the server's status read as rejected, and he wondered where that decision had been recorded, since he had edited no file.

Claude Code wrote it down for him. When someone rejects a server from the project's `.mcp.json` (the file that defines a project's MCP servers) in the approval dialog, Claude Code writes the `disabledMcpjsonServers` key to `.claude/settings.local.json`, and the server's status shows as rejected. If the server was named `filesystem`, the key looks like this:

```json
{
  "disabledMcpjsonServers": ["filesystem"]
}
```

That key is an array of server names as they appear in `.mcp.json`. A session skips a listed server without asking, so Tomás should look in the local settings file for his choice.